**Worked Example: Training and Checking a 10x Plus Smart-seq2 Integration**

A researcher holds a combined object, `adata`, with 10x and Smart-seq2 cells, a `system` label, a `sample` label and raw counts in the `counts` layer. Had the cells been different samples from one technology, the sysVI reference in the scvi-tools skill of Anthropic's bio-research plugin would point to plain scVI. It would usually do the same for 10x v2 against 10x v3, and it would suggest scVI with covariates for differing sequencing depths. Two technologies lead instead to its sysVI (System Variational Inference) workflow.

The training code in that workflow uses the standard SCVI class, with sample as the within-system batch and system as a covariate:

```python
scvi.model.SCVI.setup_anndata(
    adata,
    layer="counts",
    batch_key="sample",
    categorical_covariate_keys=["system"]
)

model = scvi.model.SCVI(
    adata,
    n_latent=30,
    n_layers=2,
    gene_likelihood="nb"
)
model.train(max_epochs=300)
```

True sysVI would be set up with `scvi.model.SysVI.setup_anndata(...)`, if the installed version has it. Because access to sysVI may differ by version, the researcher checks the scvi-tools documentation for the current API.

After training, the researcher saves the latent representation, builds neighbors on it, and computes a UMAP and Leiden clusters:

```python
adata.obsm["X_integrated"] = model.get_latent_representation()

sc.pp.neighbors(adata, use_rep="X_integrated")
sc.tl.umap(adata)
sc.tl.leiden(adata)

sc.pl.umap(adata, color=["system", "leiden", "cell_type"])
```

The last line is the integration check, showing the same UMAP colored by system, by cluster and by cell type.